The values `2026-10-21` and `managed-agents-2026-04-01` appear as headers in the example request that archives a Claude Managed Agents memory store on Amazon Bedrock. `2026-10-21` is sent in `anthropic-version`, which takes a string. `managed-agents-2026-04-01` is sent in `anthropic-beta`, which takes an array of AnthropicBeta values. Both headers are marked optional on the beta endpoint `POST /anthropic/v1/memory_stores/{memory_store_id}/archive`.